The stakeholder-summary skill in Anthropic's claude-for-legal repository calibrates each contract summary to its audience. It reads `## House style` in `~/.claude/plugins/config/claude-for-legal/commercial-legal/CLAUDE.md`, the commercial-legal plugin's config file, to learn who reads stakeholder summaries and how long they should be. If that isn't specified, the skill defaults to a reader in procurement or a department head, two paragraphs at most, and no legal terms of art. When context doesn't make the reader obvious, Claude is told to ask who the summary is for.